Does a conversation full of old reasoning eat into the token limit set for Claude's next response? On the Claude API it does not. Thinking carried in from earlier turns, or from earlier requests in the same turn, is left out of that limit. Fresh thinking generated by the request being sent is what's charged as output, occupies the context window, and counts toward `max_tokens`.